**Q: The `StructuredOutput` `tool_use` block in my Claude Agent SDK stream already contains the JSON I want. Can I grab it there instead of waiting for the end?**

Don't take it from there. The input of that `tool_use` block is an attempt by the agent, and an attempt can fail to match your schema, in which case its `tool_result` has `is_error: true` and the agent calls the tool again. The validated data is in `structured_output` on the result message, in both TypeScript and Python. Inside a Python `async for` loop over `query()`:

```python
if (
    isinstance(message, ResultMessage)
    and not message.is_error
    and message.structured_output
):
    data = message.structured_output
```

`ResultMessage` comes from `claude_agent_sdk`. Treat the run as failed if the result's `is_error` is true or `structured_output` is absent.